How many rows a query returns from the beta Usage and Cost Analytics API on Claude Platform depends on how finely it is split. Asking for no grouping and no time buckets produces a single whole-range total. Asking for model and workspace produces a row per model-and-workspace pair, through `group_by[]`, whose limit is five dimensions. Whatever the split, the period sits in `starting_at` and `ending_at`, the dimensions in `group`, and the numbers in `usage`, or `cost` for `GET /v1/organizations/analytics/cost`.